A `cache_control` marker, written `{"type": "ephemeral"}`, has limited reach in Claude prompt caching: it walks backward at most 20 positions looking for a prior cache entry. An entry farther back is not found, and the request misses the cache silently. Two fixes exist. Add an intermediate breakpoint every ~15 positions in long turns, or put the marker on a block within 20 positions of the previous turn's last cached block. On the Claude API, a run of consecutive `tool_use` blocks, or of `tool_result` blocks, counts as one position.